Which landscaping firm did this message come from? A developer of a quote-drafting tool has a message ID from last week and forty client firms it might belong to. The profile ID on the request is identical for all forty.

That sameness is by design. The tool runs on Claude Platform with one user profile covering the whole application for Enterprise Frontier Safeguards (EFS), the path for a platform that answers No about its end users and holds the key and bucket. Every request sends that profile's ID in the `anthropic-user-profile-id` header, and the profile doesn't tell customers apart.

The link has to live in the tool's own logs. With each message ID, record the ID that you already use for the customer, such as the firm's account number in your database. Looking up a message ID then leads straight to the firm.